**Choosing when Claude speaks in a Slack channel**

A team can have Claude Tag wait for a tag (**Only when @-mentioned**), judge for itself which messages warrant a reply (**Respond automatically**, the default), do the same while continuing to read however quiet or busy the channel gets (**Always awake**), or open a working session under members' new top-level messages, with some exceptions (**Start a thread session for every top-level message**). These four choices belong to one channel setting, named **How Claude participates**.